Centralized management setup in Claude Enterprise begins when an admin of any organization under the parent organization goes to admin.claude.com and proposes the parent organization admins. Admins of the other organizations then review and approve the proposal, and the last approval completes setup. Setup can't be undone, so Anthropic advises identifying the parent organization admins before starting.